A local session that started long ago but was active a moment ago does not move to the top of the Claude Compliance API's session list. Position depends on when a session began, newest first, and recent activity has no influence on it. This is the ordering rule of `GET /v1/compliance/apps/sessions/local`: its `data` array is sorted on `created_at` in descending order, equal values are settled by a fixed order on the server, and `updated_at` is never a sort key.